Code is the part of Claude Desktop connected to Claude for Government that is meant for software development. It works directly in the folder you open. Code is there only if your organization gives it to you; if you have it, select its icon at the top of the sidebar to open it.